**Satispay's Java upgrade with Claude: how long did it take?**

It took under four days. Satispay, the Italian payment network, used Claude to move its core transaction service from Java 8 to Java 21 and through a major Spring upgrade. That service is the system that runs every payment on Satispay's network. The original estimate for the job was four weeks, and Anthropic's case study describes the result as 10x faster modernization, completed safely. Among the outcomes it reports for Satispay, the case study calls this upgrade the clearest single proof point.